**Q: I wrote the batch tool spec and the `run_batch` function, but when Claude calls the tool my handler never fires. What step did I skip?**

Most likely the dispatcher case. In the Python setup from the Claude Academy course "Claude with Amazon Bedrock", tool requests from Claude go through a main `run_tool` function that picks a handler by tool name. The batch tool, which invokes multiple other tools in one call, needs its own branch there:

```python
elif tool_name == "batch_tool":
    return run_batch(tool_input)
```

The string must match the `name` in the tool specification, `batch_tool`. Pass `tool_input` directly, without the splat operator (`**`) used for other tools, since `run_batch` handles the raw input structure. Inside, `run_batch` calls `run_tool` again for each invocation in the list.